The `system` prompt of a Claude Managed Agents coordinator (beta) carries two kinds of delegation guidance: which roster member gets which work, and when to start a dynamic workflow run, a run for work with many pieces. An engineering lead can cover both in three sentences, passed here to `client.beta.agents.create()` in Python:

```python
system="You coordinate engineering work. Delegate code review to the reviewer and test writing to the test agent. For a change across many files, start a workflow run that reviews them in parallel.",
```